A release manager at a utility company is asked to let an AI tool analyze the code that currently runs the business. Her questions are whether the tool will change those files and how she can show progress to colleagues.

The Code Modernization plugin for Claude Code does not edit the legacy source code. Its commands write only to two places: `analysis/<name>/` and `modernized/`, where `<name>` is the short label chosen for the system. There is one exception she should know about: a build check writes build output where the build normally does.

For progress, each command refreshes `analysis/<name>/REPORT.html`. That is a single page with everything found so far, and she can open it or share it with the colleagues who want an update.